**Worked example: taking trademark out of scope in the ip-legal plugin**

Suppose an in-house lawyer uses ip-legal, the IP Counsel plugin in Anthropic's claude-for-legal repository, and runs `/ip-legal:customize`, the skill that adjusts an existing practice profile. The lawyer asks to remove trademark.

The request belongs to the group called IP practice profile, which lists the IP types in scope (patent, trademark, copyright, trade secret, design) and the practice orientation (prosecution, transactions, enforcement or in-house portfolio). The skill tells Claude never to delete a section of the profile. For a request to "remove" an IP type, Claude is to set it to this value and explain what drops out:

```
[Not currently in scope]
```

A second instruction may then apply. The Portfolio group covers patent families, trademark classes, key marks, countries of registration and watch services. If this lawyer's profile still has a trademark watch service configured, the change would leave the profile internally inconsistent, and the skill tells Claude to flag that tension.

The skill names one other example of inconsistency: an aggressive enforcement posture combined with "all C&Ds go to outside counsel", where C&D means a cease-and-desist letter.

Other groups are not reopened during this exchange, because the skill calls for one change at a time and tells Claude not to re-ask the whole interview. The lawyer therefore should not be questioned again about People, the group covering IP counsel, outside firms by IP type, the enforcement escalation chain and the invention committee. The same holds for Risk posture, which is conservative, middle or aggressive and covers what each means for clearance thresholds, freedom-to-operate (FTO) opinions and cease-and-desist escalation.